**Q: Odd one: I signed in to Claude for Government on the web through Okta, then connected Claude Desktop a minute later and never saw the Okta screen. Is our single sign-on broken?**

What you saw is expected behavior. Once single sign-on is connected in Claude for Government, sign-ins are redirected to your agency's identity provider, which is Okta in your case. The exception is a second sign-in from the same browser within a few minutes of the first, which may not be redirected again. Connecting Claude Desktop right after signing in on the web is exactly that situation. To check the connection itself, a tenant administrator can select **Test sign-in** after saving the configuration on the Identity and access page.